**Timeline: a pool heater on the seasonal watch list**

The inventory-planner skill in Anthropic's small-business plugin (anthropics/knowledge-work-plugins) uses a pool heater to show its one exception for items that are not selling.

**February.** The heater's velocity, or units sold per day, is zero. Ordinarily such an item has no days of cover: dividing stock by zero gives an error or an absurd number, and nothing is running out. The skill skips the calculation and sends the item directly to the slow-mover list along with the cash tied up in it.

**The owner names a season.** Ray, the owner, says it starts around May 15. This has to come from the owner; the skill does not let Claude infer a season from a quiet month or from what the item sounds like. The heater now goes on a dated watch list:

```
Pool heater, 400k BTU        SKU PHT-400
  Velocity      0/day (28d) — Ray says the season starts around May 15
  On hand       4 units
  Decide by     April 10 — 35-day lead time from the season start
  Status        WATCH, not a slow mover
```

**April 10.** This is the decide-by date, the season start minus the lead time. Every watch entry must carry a date, because an undated "seasonal, check later" is how a business misses the first hot week entirely. If there is still no sales history on this day, Claude is told to ask the owner and not to size an order from a season that has not started.

**Around May 15.** The season begins, by Ray's estimate.

New products meet similar caution about thin data. An item with under 28 days of history has no reliable 28-day velocity, so the skill has Claude write "not enough history" by SKU instead of annualizing a week of sales.